After switching an audit agent so that Claude drives its tools from code, a platform engineer notices more requests to Claude in his logs than before. He suspects a bug in his loop.

Extra requests can come from Programmatic Tool Calling (PTC) itself, the Claude API feature in which Claude writes code that calls tools within the Code Execution environment. The Claude Cookbook's Python tutorial (November 24, 2025, `claude-sonnet-4-6`) noted that PTC may need more API calls than traditional tool calling in its team expense example. Its explanation was that with PTC Claude writes more structured, sequential code that follows best practices, for instance fetching expenses in one step and checking budgets in another. The engineer should therefore compare token totals as well as request counts, since the tutorial judged the token savings to far outweigh the small rise in round trips.